**Listing Claude models with a gcloud access token**

For a developer working in a Google Cloud project, the available Claude models can be fetched using an access token from the gcloud command line, inserted into the `Authorization` header by shell substitution:

```bash
curl https://claude.googleapis.com/v1/projects/$ANTHROPIC_GOOGLE_CLOUD_PROJECT/locations/global/workspaces/$ANTHROPIC_GOOGLE_CLOUD_WORKSPACE_ID/invoke/v1/models \
    -H 'anthropic-version: 2026-10-21' \
    -H "Authorization: Bearer $(gcloud auth application-default print-access-token)"
```

Both the project and the workspace are identified in the path, through `ANTHROPIC_GOOGLE_CLOUD_PROJECT` and `ANTHROPIC_GOOGLE_CLOUD_WORKSPACE_ID`, so the command sends no workspace header. It is the Google Cloud (Anthropic managed) version of the List Models call in the beta Claude API reference.